# Code review: a Google Cloud workload identity provider for Claude Tag

A teammate submitted provider settings for Claude Tag's federated agent access, in which Google Cloud's workload identity pool exchanges Claude's identity token for access. The goal was to admit every agent in the organization. The submitted attribute condition was:

```
assertion.sub == "wimse://identity.anthropic.com/org/<your organization ID>/agent/"
```

**Blocking: this condition can never be true.** The string is the **Subject prefix**, and each real subject goes on past it with an agent's ID, so equality fails for every token. Replace it with a prefix test:

```
assertion.sub.startsWith("wimse://identity.anthropic.com/org/<your organization ID>/agent/")
```

An equivalent option, available if `attribute.org` is mapped from `assertion.tenant`:

```
attribute.org == "<your organization ID>"
```

Keep `==` on the subject only for full subjects. If the team later lists them, the list has to contain the subject of the agent making the request, and each entry should be checked against the **Subject prefix** before it goes in.

**Verify the provider's other fields.** The issuer is `https://identity.anthropic.com/agents`. The attribute mapping sets `google.subject` to `assertion.sub`, and adds `attribute.org` to `assertion.tenant` whenever the condition or grants use that attribute. The value typed into **Workload identity provider** in the Claude console has to be the provider's full resource name, since that name is the token's audience.

**Missing from the change: the service account grant.** This connection names a service account, so the federated identity needs a role on that account permitting `iam.serviceAccounts.getAccessToken`. `roles/iam.workloadIdentityUser` is one such role. A connection that names no service account doesn't need this grant.